Before a nonprofit's finance lead adds a new accounting connection to Claude, she asks Dele, the organization's part-time IT administrator, for a simple inventory: which tools does it list? Dele keeps a short record of such details for everything the staff installs.

He opens the Entendre page in the Claude marketplace, at claude.com/marketplace/plugins/entendre. Entendre connects Claude to Entendre's Unified API for work on accounting data, under the tagline "Manage accounting and reporting with agents." Under the heading "Tools," the listing names three:

- `list_directory`
- `read_file`
- `execute_code`

Dele copies those three names into his record exactly as written and notes that they are the tools named on Entendre's Claude marketplace listing.